**Once Terraform has created an Anthropic RBAC group, which values can I read back from it but not set myself?**

Five attributes of the Anthropic Terraform provider's `anthropic_beta_rbac_group` resource are read-only: `id`, `created_at`, `updated_at`, `role_ids` and `source_type`.

The `id` is a String holding the RBAC Group's ID. Both `created_at` and `updated_at` are Strings in RFC 3339 timestamp format; the first records when the group was created and the second when it was last updated. The `role_ids` attribute lists the RBAC Role IDs attached to the group, and `source_type` says how the group was created. The arguments that you do set are the required `name` and the optional `deletion_protection`.